**When Square funds arrive**

The next business day is the default arrival time for money paid out by Square, says the month-end-prep skill's settlements reference in Anthropic's Small Business plugin. It records one exception that matters when reconciling payouts against QuickBooks: funds may land on the same date as the transaction. That same-day case applies if the user has Square Instant Transfer.